**Q: I just installed the Claude Code extension for VS Code and the panel looks different from my friend's. Why is that, can I change it, and what does the new design offer?**

Claude Code 2.1.339 changed new installs of the VS Code extension to start in the panel's new look, which may explain the difference. To go back, turn off `claudeCode.newLook` in the settings.

Among the additions to the new look in that release:

- Claude can suggest a follow-up task, and one click starts it in a new session.
- Find searches the chat with Ctrl+F (Cmd+F on macOS).
- Claude can rename its session when you ask or when the topic has clearly changed.
- Forms let you answer MCP servers that ask for your input.